**How to run the `ant` CLI worker for a self-hosted environment**

Claude Managed Agents can execute tools on your own machines through a self-hosted environment. The `ant` CLI includes a worker for it: a process that polls Anthropic's work queue and runs six built-in tools, `bash`, `read`, `write`, `edit`, `glob` and `grep`. That set is fixed, so an agent with custom tools needs the SDK worker.

1. **Provide the key and start polling.**

```sh
export ANTHROPIC_ENVIRONMENT_KEY=sk-ant-oat01-...
ant beta:worker poll --environment-id env_... --workdir /workspace
```

2. **Pick the working directory.** Tools operate in `--workdir`, and tool calls are sandboxed to it. Omitting the flag selects `.`, the current directory.

3. **Decide between flags and variables.** Unset flags fall back to `ANTHROPIC_ENVIRONMENT_ID` and `ANTHROPIC_ENVIRONMENT_KEY`. When `--environment-key` is given, it wins over the variable.

4. **Review the remaining options.** `ant beta:worker poll --help` describes `--unrestricted-paths`, `--log-format` and `--max-idle`, whose default is `60s`. The CLI flag `--unrestricted-paths` should not be confused with the SDK's old `unrestricted_paths` option, which now raises when passed and has given way to listing directories in `allowed_roots`.

5. **Give each session its own container, if wanted.** Add `--on-work <script>` and the poller invokes your script for every work item. In the container that the script starts, make `ant beta:worker run --workdir <dir>` the entrypoint. Use the SDK worker there when the session relies on memory stores.

6. **Stop it with a signal.** After SIGTERM or SIGINT, the poller drains whatever work is in flight and then exits cleanly.